Team structure, org reviews, formal process and the cadence of check-ins were all shaped by one bottleneck: how quickly engineers could write code. With engineering now moving so fast, that whole setup has to be reconsidered. This argument came from Boris Cherny, who created Claude Code at Anthropic, in an Office Hours with Boris Cherny conversation with Andy Fang, the co-founder and CTO of DoorDash.